`/simplify [target]` is a Claude Code skill that looks through changed code for cleanup opportunities and applies the fixes. It runs four review agents in parallel. They cover reuse of existing helpers, simplification, efficiency, and whether the change sits at the right level of abstraction. Passing a path or a PR reference points the review at that specific target. Correctness bugs are outside its scope; `/code-review` is the command that finds those.

```text
/simplify
```